Clarivate IPOne CompuMark Trademark MCP, the server offered through a plugin in the Claude marketplace, pairs two things according to its listing: broad jurisdiction coverage and flexible search options. The listing names six subjects for those search options. They are mark names, phonetic variations, applicants, classes, goods and services, and filing details.